**Q: I administer our AWS account. If we don't want certain websites showing up when Claude uses the AWS Web Search plugin, I assume we have to exclude them search by search?**

You don't have to do it per search. AWS Web Search, the Claude marketplace plugin, runs its searches through an AgentCore Gateway in your own AWS account, and administrators can set a domain blocklist on that gateway. A domain blocklist is a list of web domains to be blocked. The plugin's listing states that a blocklist set on the gateway applies to every search, so the control sits with the administrator at the gateway level.